A contracting officer tries to log in to Claude Desktop, finishes the browser step, and lands on a Microsoft page that reads "You cannot access this right now". The organization owner he calls starts hunting through the Claude for Government portal for a switch to flip. There isn't one. That page means a Conditional Access policy blocked the sign-in, and neither Claude Desktop nor the Claude for Government web portal has anything that changes the outcome.

The ticket belongs with the agency's identity team, which is the group that resolves the block. The owner's useful move is to forward the report to that team, noting the exact page title the officer saw.